**Our tunnel client logs `is below minimum supported version`. We've run MCP tunnels in Claude Enterprise for a long time. Is it enough to bump to the newest release as usual?**

Usually yes: upgrading to the latest release is the fix. The exception may apply to a long-running install like yours. A research preview tunnel on a release earlier than 3.0.0 needs the Upgrading from research preview procedure instead of the ordinary upgrade.

To tell which kind you have, ask an Owner to open the tunnel's page from **Organization settings > Tunnels** in claude.ai. A research preview tunnel shows a **Beta** badge or **Beta token**, or its page lacks a **Connect tokens** section.